On launch day, an interactive storytelling platform wants its moderation database to start out complete, including users whom Anthropic limited months ago. The developer assumed that registering a notification URL would replay the history.

It won't. With organization webhooks (beta on the Claude API), no `user_profile.enforcement_action_opened` event arrives for a restriction or ban that opened before Anthropic turned on event delivery for the organization, or before the endpoint was registered. Delivery of user profile events isn't live either, so Anthropic doesn't send them.

Earlier actions still appear on the profiles. To backfill, list user profiles with both filters:

```
enforcement_status[]=restricted
enforcement_status[]=banned
```

Keep requesting pages until `next_page` is `null`. A response might return fewer profiles than `limit`, or none at all, before the list ends, so a loop that stops at a short or empty page can miss users.